**How to draft supplier emails under `supplier-quote-request`**

Step 9 of the `supplier-quote-request` skill, part of the Claude for Manufacturing plugin, sets out how Claude should prepare the emails that invite bids on a released request-for-quote (RFQ) package. The buyer sends them; the skill only drafts.

1. **Write a separate email for each supplier.** Address it to that supplier alone. A single message with all bidders in To or CC is ruled out, since it would give each of them the names of the competition.

2. **Name the package without attaching it.** The buyer adds the RFQ package as the attachment, and the email identifies it by title and revision.

3. **Include the required content.** Every draft has the addressee, a subject containing the event reference, the package title and drawing revision, the response due date, who to send the bid to, the technical contact, and a line stating that the bid must follow the mandated format in the package.

4. **Put the draft in the reply between its own delimiters.** Saving a copy to a file does not replace this.

```
=== SUPPLIER EMAIL — SENDABLE — VEND-5133 Example Plating ===
…
=== END ===
```

5. **Read each block alone and check it.** This is the outbound document check defined in `shared/secret-config.md`, the same one applied to the package. Reject the block if it holds any of the following:
   - another supplier's name
   - a unit price, PO number or total from purchase-order history
   - a target price
   - a rate from an `MFG_*` variable or the plant profile
   - anything about other bids